**Briefing: sensor evidence in Claude for Manufacturing's breakdown diagnosis**

**Scope.** This briefing covers how the breakdown-diagnosis skill, part of Anthropic's Claude for Manufacturing plugin, handles the "sensor window" when a machine fails.

**What is pulled.** A plant's historian logs temperature, vibration, pressure and spindle load at high frequency. The skill takes a configurable period of that data from before the failure.

**What is looked for.** Claude is told to read shapes, meaning excursions, trends and step changes, rather than only checking whether an alarm limit was breached. The skill's reference file illustrates the difference with a vibration reading that rises steadily for six hours and stays under its alarm limit the whole time. It describes that as a bearing failing in plain sight, about which a threshold check reports nothing at all.

**Three named shapes.** The reference gives what each one typically means:

| Shape | Typical meaning | Detail |
|---|---|---|
| A steady climb | Progressive wear | Bearing, tool, belt |
| A step change | Something discrete happened | A part let go, a setting changed, a fixture moved |
| An excursion that recovered | An intermittent fault | The hardest kind to catch and the most valuable to have caught |

**Main hazard.** The window has to cover the failure event, and Claude is told to verify that it does. If the export stops an hour before the failure, Claude must say so and must not reason from adjacent data as if it were the event. The reference calls that mistake the highest-risk error available in reading the sensor window.

**When nothing was logged.** Most assets in most plants are not instrumented, according to the reference, so the skill carries on with its other four kinds of evidence and states that sensor evidence was unavailable.